Staff at a public aquarium use an agent that can reorder frozen fish food, and a curator must okay each order first. The developer can see the request arrive but is unsure what to send back.

Claude Managed Agents (under `client.beta` in the TypeScript SDK) marks such a request with `evaluated_permission === 'ask'`. The value can appear on an `agent.tool_use`, `agent.mcp_tool_use` or `agent.custom_tool_use` event. The reply is a `user.tool_confirmation` event with two fields to fill in:

```ts
await client.beta.sessions.events.send(session.id, {
  events: [{
    type: 'user.tool_confirmation',
    tool_use_id: event.id,
    result: 'allow', // or 'deny'
  }],
})
```

Despite its name, `tool_use_id` takes the ID of the event that asked, which typically starts with `sevt_`. A `toolu_...` ID is the wrong value here. `result` accepts only `'allow'` or `'deny'`, matching the curator's two buttons.